One rubric for everything seemed simplest to the developer of an agent that adds missing alt text and keyboard shortcuts to a web app. The agent runs on the Claude API and opens pull requests, and a grading model rates each one on correctness, tidiness and write-up together.

When an agent acts on an environment, the work divides differently. Programmatic end-state checks carry the score: run the task in a disposable workspace, then verify in code that tests pass, the diff applies cleanly and the expected files and values are present. A model-based grader goes on top only for taste dimensions that those checks can't see. It can be a rubric judge, which scores against written criteria, or a pairwise judge, which compares two outputs. Here it would assess readability, how minimal the diff is, and the quality of the PR description.